A managing partner at a mid-sized law firm wants a real account of how a company that serves lawyers and accountants decides to put AI in its products, told by someone who has done it for years. Anthropic published one on July 8, 2026, titled "Working at the frontier: How Thomson Reuters builds AI for high-stakes professional work." It centers on Joel Hron, CTO at Thomson Reuters, who has spent years putting AI inside products trusted by lawyers and accountants, and it explains why he considers Claude Fable 5 a critical evolution in what is possible with AI for knowledge work. The article lists three Anthropic products: Claude Platform, Claude Enterprise and Claude Code. At a listed reading time of 9 minutes, it covers model evaluation for legal work, agent-first product design and Hron's view of AI's return on investment.